`iteration` numbers the grading passes of an outcome in Claude Managed Agents (beta), where an outcome is a task scored against a rubric in a revise loop. The count is 0-indexed, so the grader's first pass is `iteration: 0` and its second is `iteration: 1`. Two event types list the field: `span.outcome_evaluation_start`, emitted when the grader begins scoring that iteration, and `span.outcome_evaluation_end`, emitted when it finishes one.